After an afternoon of configuring credentials and writing event handlers, Ana has two Zoom clients defined in her Node.js app, one for a chat bot and one for team chat. Nothing is listening yet, and she asks what brings the app to life.

For Zoom Rivet, the library that provides these module clients, the rivet-sdk skill in the partner-built Zoom plugin (anthropics/knowledge-work-plugins) says a server is started with this call:

```
await client.start()
```

It returns the server handler/address. The skill adds a condition that applies to Ana: multi-module apps should assign each module a unique port. It warns that when modules share one port by mistake, webhook routing and verification behavior can break in non-obvious ways. Ana should give her `ChatbotClient` and `TeamChatClient` different `port` values before starting them.